After seeing his fifth doctor without a clear answer, a man wonders whether his long search for an explanation is unusual among people whose condition turns out to be uncommon. Figures cited in Anthropic's case study of Juno, an AI health assistant for chronic illness that runs on Claude, describe how long that search tends to be. For rare conditions, studies have found that reaching a correct diagnosis in the U.S. takes an average of 7.6 years. The path involves visits to as many as eight physicians and two to three misdiagnoses along the way. These numbers apply to rare conditions, where the path to diagnosis is longest. Juno wants to compress it by organizing medical history, lab results and daily conversation into something a doctor can read in a page.